**Spawn-script setup: image, script, poller**

The spawn script is one of three ways to give each Claude Managed Agents (beta) session its own self-hosted sandbox. Setting it up takes three steps:

1. Build a sandbox image with `ant beta:worker run` as its entrypoint.
2. Write a script that forwards the session details into a fresh sandbox.
3. Start the poller on the host.

```bash
ant beta:worker poll --on-work ./spawn.sh
```

The poller, which is part of the `ant` CLI, claims work items and calls `spawn.sh` one time for each.